**Q: Quick summary please: what does MCP's SEP-2468 actually do?**

SEP-2468 is a Model Context Protocol (MCP) proposal, created 2026-03-25 and now Final, aimed at authorization mix-up attacks, in which a client attributes an authorization response to the wrong server. It recommends that MCP authorization responses carry an explicit issuer parameter, `iss`, and requires clients to validate it, following RFC 9207. With each response tied to the identity of one authorization server, an MCP client can spot and reject a response from an issuer it wasn't expecting. That makes the protocol more robust in environments with several identity providers (IdPs). The SEP records the design as accepted; the current MCP specification is authoritative for present requirements.